The readiness matrix in Anthropic's Enterprise AI Transformation Guide rates each of its eight dimensions, such as executive commitment or data infrastructure, on a scale from 1 to 6. That scale is divided into three named levels. "Building foundation" covers scores of 1-2, "Growing capability" covers scores of 3-4, and "Transformation ready" covers scores of 5-6. An organization records its own score for every dimension.